The Claude Design, Claude Slides, and Claude Docs templates, in beta on paid plans as of September 16, 2026, have different defaults depending on the plan. Anthropic turned them on by default for Pro, Max, Ultra, and Team. On Enterprise they are off until an Owner turns them on, and the Owner enables each one individually.